**Q: If I've understood correctly, Zoom's Component View lets me give the default view and the ribbon view different dimensions. True?**

True. In Zoom Meeting SDK Web Component View, `customize.video` in `client.init()` has a `viewSizes` object that takes a `width` and `height` for the `default` view and another pair for the `ribbon` view. The same `video` object holds `isResizable` and `popper.disableDraggable`. This example comes from the Component View skill in the partner-built Zoom plugin for Claude:

```javascript
await client.init({
  zoomAppRoot: element,
  customize: {
    video: {
      isResizable: true,
      viewSizes: {
        default: { width: 1000, height: 600 },
        ribbon: { width: 300, height: 700 }
      },
      popper: { disableDraggable: false }
    }
  }
});
```